An `InvalidArgument` error appears in Office JS, Excel's add-in API, when `.values` is set on a range after `.merge()` has been called on it; the merged range keeps reporting the dimensions it had before merging. Reversing the order avoids this. Put the text in the top-left cell only, then merge the whole range and apply formatting:

```js
ws.getRange("A1").values = [["..."]];
ws.getRange("A1:H1").merge();
```

Anthropic documents this pitfall for Claude in comps-analysis, the comparable company analysis skill in the anthropics/financial-services repository.